**Q: What code gets deleted once the subagents are folded in the single-agent-loop-kit support-desk example?**

The plan from the 2026-10-08 audit in anthropics/single-agent-loop-kit calls this "glue" (routers, classifiers, planners and context passing) and lists what goes away as subagents fold into the main agent:

- the `delegate` tool and its enum of specialists (`orchestrator.py:10-24`)
- the "write the final reply from their summaries" step (`router.md:25`), together with the brief/summary hops
- the router's team rules about routing order (`router.md:17-19`)
- `run_subagent` and the per-agent loop (`subagents.py:45-55`)

The last item has an exception: it stays only for diagnostics, which is to be called as a tool. The claims pieces, `handoff_to_claims` and `ClaimsSession`, are not removed.